**We renewed the MCP tunnel's server cert by hand last night and traffic is back. Why did it lapse at all, and where do I look? Claude Enterprise.**

When the tunnel's setup component issues the server certificate, a renewal is meant to run daily. Needing a manual run suggests that something blocked it, so find and correct whatever stopped the daily renewal, or whatever interrupted your manual run.

Where to look depends on the install:

- **Helm:** read the logs from the failed Jobs of the renewal CronJob (`mcp-tunnel-cert-renew` under the default install name), and check the `cert-renew` rule in the egress policy.
- **Docker Compose:** check the renewal schedule.